A commodity buyer is about to phone a casting vendor over porous housings. The investigators sound certain, but she wants to know what points the other way before the vendor's engineers raise it themselves.

She gets that by design from the `root-cause-capa` skill in Anthropic's Claude for Manufacturing plugin. When purchased material is the leading candidate cause, the skill has Claude emit a supplier-caused flag, shaped by the contract in `shared/contracts/supplier-caused-flag.md`. That contract requires two fields every time: `evidence_against` and `competing_candidates`.

Both remain mandatory even when the determination is confident. The stated purpose is that "a supplier is never accused on half the picture." The flag behind the buyer's call therefore carries the contradicting evidence and the other explanations that were considered, alongside the case against the castings.